**I'm porting a cleanup script from raw HTTP to the SDK. It inspects a file, then removes it. I can't spot a method that matches GetFile. What's it called?**

Look for `retrieve_metadata`. That is the SDK method name for GetFile in the Claude Files API, and the name reflects what comes back: the file's metadata. The contents come from a separate operation, DownloadFile.

Both steps of your script use one path, distinguished by HTTP method:

```http
GET    /v1/files/{file_id}   # GetFile, SDK method retrieve_metadata
DELETE /v1/files/{file_id}   # DeleteFile
```

The inspection step maps to the `GET`, and the removal step maps to the `DELETE`. Neither request needs a beta header, since the Files API is out of beta.